General App (OAuth) is the Zoom app type that chatbots require, according to the API Selection Guide in the team-chat skill of the partner-built Zoom plugin for Claude (anthropics/knowledge-work-plugins). The guide rules out Server-to-Server OAuth, abbreviated S2S, on the grounds that S2S apps don't support the Chatbot feature. It files the belief "I need to use Server-to-Server OAuth for bots" under common misconceptions.